**The wait tool (`wait_20261101`)**

The wait tool belongs to async tools in the Claude API, the feature that lets an application answer a slow custom tool call at once and send its result later. The tool gives Claude a way to wait for that result. Declare it in `tools`, on a model that supports async tools:

```json
{ "type": "wait_20261101", "name": "wait", "max_wait_seconds": 600 }
```

The API passes the value of `max_wait_seconds` along to Claude but doesn't enforce it. Applying the limit is your application's job.